An emergency management agency on Claude for government has two access levels, each capped at a fixed number of people. Hassan, an organization owner, wants the one for dispatch planners to come ahead of the general one when new members are placed.

These access levels are seat tiers, which bundle the Claude models a user may access with how much the user may spend. The **Sort order** setting gives a tier its place in the order in which tiers with a seat limit take new members, lowest number first. Hassan goes to **People > Tiers** in the organization admin portal, opens his self-managed tier (one the organization created itself), and gives it the lower number in the **Edit** form. With 1 on the planners' tier and 2 on the general tier, the planners' tier comes first in that order.